The Zoom plugin's Video Management reference, a file in the rest-api skill of this partner-built Claude plugin, carries a warning about scopes, the named permissions that an operation requires. It notes that Zoom scope names are defined per operation and frequently use granular names. Its instruction is direct: "Check the API Hub operation page for the exact scopes before implementation." The endpoint tables in the file give method, endpoint, summary and operation ID, with no scope column.